**The Checkly Plugin: An Overview**

The Claude marketplace lists a plugin called Checkly at claude.com/marketplace/plugins/checkly. Its listing describes it as "Checkly skills for creating, testing, and managing monitoring checks with AI coding agents." The intended user of these skills is therefore an AI coding agent, and the work they cover spans three activities on monitoring checks: making them, trying them out, and looking after them afterward.

Two skills come with the plugin. One carries the plugin's own name, `checkly`. The other is called `playwright-best-practices-for-agents`.

The `checkly` skill deals with monitoring checks directly. It is described as a way to set up, create, test and manage those checks, and the tool it works through is the Checkly CLI, the command-line interface for Checkly. Compared with the plugin's one-line summary, the skill's description adds a fourth verb, setting up, ahead of creating, testing and managing.

The second skill has a different subject, which is Playwright tests written in TypeScript or JavaScript. It supplies best practices that the listing calls "agent-first", and those practices address how such tests are written, structured, debugged and stabilized. They are built around Playwright's agent CLI, whose name is `playwright-cli`.

Each skill is thus paired with its own command-line tool: `checkly` with the Checkly CLI, and `playwright-best-practices-for-agents` with `playwright-cli`. The listing page offers an "Add to Claude" button and shows both skills under the heading "What's included".